# Tracing fast mode spend in Claude Code: a checklist

Fast mode runs supported models at lower latency for a higher per-token price. When the bill looks larger than expected, find out where the spend is recorded, then look for causes.

## Identify how you signed in

Run `/status`. A `Login method` row, for instance `Claude Max account`, means a Claude subscription. An `API key` row means your requests bill to a Claude Console organization.

## Look in the matching place

| Account | Who pays | Where to look |
| - | - | - |
| Pro, Max, Ultra | You, from usage credits | **Usage credits** section of **Settings > Usage** on claude.ai |
| Team, Enterprise | The organization, from its usage credits | `/usage` for your own usage-credits spend |
| Claude Console | The organization, with its other API usage | Console Usage and Cost pages |

The Pro, Max and Ultra figure is this month's usage-credits total. Fast mode is inside it, with no separate line. Console can split it out: choose **Speed** in the **Group by** menu to see fast mode apart from standard-speed usage. That choice is offered only when the selected date range contains fast mode usage.

## Consider two less obvious causes

**Toggling mid-conversation.** The first activation in a conversation bills the history so far as a cache write at fast mode pricing, a charge that is smallest at the start. Because the two speeds have separate caches, every later switch bills some or all of the conversation again.

**A move away from Opus 5.6.** On the Anthropic API, a selected Opus 5.6 runs at standard speed even with `/fast` showing **ON**. After a flagged request, though, Claude Code can shift the session to a model with fast mode, such as Opus 5, and later turns can then carry fast mode pricing if the toggle is on.